Anthropic-managed or self-hosted: those are the two kinds of sandbox available to a Claude Managed Agents (beta) session, meaning a running instance of an agent. With the first, Anthropic manages a sandbox in the cloud. With the second, the sandbox sits on infrastructure that you own. A developer records this decision by configuring the environment, not the agent.